Enterprise Frontier Safeguards (EFS) is in beta and gives eligible organizations Zero Data Retention with Claude's most capable models. Its reach on Claude Platform is wider than those models alone. In a workspace where EFS has taken effect, it also governs requests to models that don't require data retention. A model having no retention requirement does not exempt its requests, because EFS applies to every request to every model in the workspace.